**If I hand the decision about reasoning length to Claude, do I lose all say over cost? I'm on a 4.6-generation model with the Go SDK.**

You keep a control, just a different one. With adaptive thinking, the recommended mode for Claude 4.6+ models, Claude works out dynamically whether a request calls for thinking and how much of it. You don't supply a token count. What you do supply is the `effort` parameter, which combines with adaptive thinking to trade cost against quality.

In the Anthropic Go SDK, set `Thinking` on `anthropic.MessageNewParams` to the adaptive variant:

```go
adaptive := anthropic.ThinkingConfigAdaptiveParam{}
thinking := anthropic.ThinkingConfigParamUnion{OfAdaptive: &adaptive}
```

Then choose the level with `Effort` under `OutputConfig`.